`client.Organization.SpendLimits.IncreaseRequests.Deny` is how the Anthropic Go SDK denies a spend limit increase request. It takes a context, the request ID string and an `anthropic.OrganizationSpendLimitIncreaseRequestDenyParams` body, then POSTs to `/v1/organizations/spend_limit_increase_requests/{spend_limit_increase_request_id}/deny`. Its return type is `*anthropic.SpendLimitIncreaseRequest`. The sibling method `Approve` differs here, since it has a response type of its own, `*anthropic.OrganizationSpendLimitIncreaseRequestApproveResponse`.

```go
client.Organization.SpendLimits.IncreaseRequests.Deny(
	ctx context.Context,
	spendLimitIncreaseRequestID string,
	body anthropic.OrganizationSpendLimitIncreaseRequestDenyParams,
) (*anthropic.SpendLimitIncreaseRequest, error)
```